# Decision guide: adapting the AWS example of Claude apps gateway

Anthropic's AWS example for Claude apps gateway, a private HTTPS endpoint that Claude Code developers sign in to, makes several choices for you. It's a working example for infrastructure you manage, not a supported production deployment, so it helps to know which choices can change.

**ECS or EKS?** Both work. The gateway container can run as an Amazon ECS service on AWS Fargate or as an Amazon EKS Deployment. The choice affects how the gateway's IAM role is attached: as the ECS task role, or on EKS via IAM Roles for Service Accounts (IRSA).

**Okta or another identity provider?** Okta is only the example. Any identity provider that complies with OpenID Connect (OIDC) works.

**Bedrock or Claude Platform on AWS?** The example forwards model requests to Amazon Bedrock. The gateway also supports Claude Platform on AWS, which is the Claude API operated by Anthropic with AWS authentication and AWS Marketplace billing. You can use it instead of Bedrock or next to it. Expect a different upstream entry, different credentials and different IAM permissions from the Bedrock-scoped ones; everything else in the example applies unchanged.

**US region or elsewhere?** With Bedrock, a US region that serves the Claude models you need fits the example as written. The gateway's built-in model catalog resolves to `us.anthropic.*` inference profiles, and the example's IAM policy grants those ARNs. Outside the US, two edits are needed: add a `models:` block listing that geography's inference-profile IDs, and change the IAM policy's ARN prefix to match.